A staff engineer has been collecting tips about AI-assisted development from chat threads and hallway conversations into a shared document. The advice contradicts itself, and nobody can say which parts have ever been tried in a real organization. She would prefer guidance drawn from people who do this work regularly.

Claude Academy's AI-native SDLC playbook, a guide to an AI-native software development lifecycle, fits that need because of where its content comes from. It consolidates many of the real best practices that Anthropic's Applied AI team carries out daily for customers, and it is intended as a practical and actionable resource. She can check her document against the playbook and see which tips match customer work. The playbook gathers many of that team's practices and does not claim to hold all of them.